Luis maintains a multi-turn coding helper that talks to Claude on Google Cloud's Vertex AI. Now and then a reply includes an unreadable encrypted chunk where the reasoning should be. He figures it is useless, so he plans to filter it out of the conversation history before the next request.

That chunk is a redacted thinking block, and it still has a use. With extended thinking enabled, Claude's reasoning is sometimes flagged by internal safety systems, and the response then carries a `redacted_thinking` block rather than raw thinking text. It contains the actual thinking in encrypted form. Luis cannot read it, but he can still include the block in future conversation turns so that Claude doesn't lose context from its previous reasoning. Instead of filtering, he should keep the block in the assistant message that he sends back with the history.